**Unpinned aliases on third-party providers**

The Claude Code aliases `fable`, `opus`, `sonnet` and `haiku` resolve to a built-in default model ID for each provider when a third-party deployment has not pinned its models. Pinning is the act of setting version-specific IDs yourself. The built-in default has two weaknesses: it can lag the newest Anthropic release, and it may point to a model that is not yet enabled in a user's account.